**There's an `"evaluated_permission": "ask"` on one of my Managed Agents events. What is it telling me, and does it only show up for MCP tools?**

It marks a paused tool call, one that waits until your client answers it. In Claude Managed Agents (beta header `managed-agents-2026-04-01`), it is not limited to MCP. Three event types can carry it: `agent.tool_use`, `agent.mcp_tool_use` and `agent.custom_tool_use`.

Two permission policies lead to `ask`. One is `always_ask`. The other is `auto`, in cases where there is no determination, so a client using `auto` must also handle paused calls. To answer, post a `user.tool_confirmation` event to `/v1/sessions/$SESSION_ID/events`, with the paused event's `id` as `tool_use_id` and a `result` of `allow` or `deny`. Choose `deny` when nobody is watching the run.